Priya maintains a small Node.js service for a logistics company whose engineering runs on Amazon Web Services. Her manager wants the service to summarise delivery notes with Claude and wants the calls to go through AWS Bedrock. Priya had started sketching her own request code before she checked whether a library already existed.

One does. The Anthropic SDK for AWS Bedrock is a library that provides convenient access to the Claude API via AWS Bedrock. It is published on npm under the name `@anthropic-ai/bedrock-sdk`, and Priya adds it to her JavaScript or TypeScript project with one command:

```sh
npm install @anthropic-ai/bedrock-sdk
```

After installing, she imports the `AnthropicBedrock` client from that package. Her runtime needs to be a supported one, and for Node.js that means version 18 LTS or later, in a release that has not reached end of life.